While updating her team's onboarding guide, Naledi Park compares her old screenshots to the current Claude Code terminal and finds that some labels no longer match. The guide mentions "Claude Code on the web" in several command messages, and she can't find that phrase there anymore.

Claude Code 2.1.274 changed the wording. The GitHub line in `/status` now reads "Cloud sessions". Messages from `/web-setup`, `/ultrareview` and teleport now say "cloud session" where they used to say "Claude Code on the web".

For her guide, Naledi retakes the `/status` screenshot to show the "Cloud sessions" line, and she replaces the quoted messages for `/web-setup`, `/ultrareview` and teleport with the new "cloud session" wording.